**Entity type and date added for the Entra tenant events in Claude Enterprise audit logs**

`org_entra_tenant_linked` and `org_entra_tenant_unlinked` are the Claude Enterprise audit log events for connecting and disconnecting a Microsoft Entra tenant. Both have an entity type of n/a. In these logs an entity represents what an event affects, such as an `account` or an `sso_connection`, and neither Entra event is tied to one. Each is listed with a date added of 2026-11-23. The tenant involved is identified through the event info field `entra_tenant_id`.